**Decision guide: an MCP tool failed in Claude Code, so what comes next?**

MCP servers supply tools that Claude Code can call. When a call goes wrong, the wording of the error decides between four responses: bring the server back, remove it, verify before retrying, or report a bug.

*Bring the server back.* `MCP server "<name>" is disabled — re-enable it via /mcp to use its tools` means that the server is switched off. Run `/mcp` and re-enable it, and its tools are usable again. `MCP server "<name>" has stopped. Call one of its tools or reconnect it.` gives two options: make a call to any of that server's tools, or reconnect the server.

*Remove it.* `Anthropic retired the Documents server` is resolved by uninstalling the Documents plugin or by removing the Documents MCP server.

*Verify, then retry.* Two connection failures leave the outcome of the call unknown: `closed (ECONNRESET) before tool "<tool>" answered` and `failed with a TLS error (EPROTO) before tool "<tool>" answered`. Find out whether the tool call ran before you send it again.

*Verify and report.* `The server's response is not a valid MCP response, so it was not read` calls for the same check on whether the request ran. It also needs a report to the author of the MCP server.

| Wording | First move |
| :- | :- |
| `is disabled` | Re-enable through `/mcp` |
| `has stopped` | Call a tool or reconnect |
| `retired the Documents server` | Uninstall or remove |
| `ECONNRESET` or `EPROTO` | Check whether the call ran |
| `not a valid MCP response` | Check whether it ran, then tell the author |